**Design note: human review of MCP sampling in a client application**

*Context.* The application is a Model Context Protocol (MCP) client on protocol version `2026-07-28` that already supports Sampling, the feature by which servers request LLM generations through the client. Sampling is deprecated in this version, so the design covers the period until migration.

*When requests arrive.* Servers use sampling for agentic behavior, nesting LLM calls inside their other features. A sampling request therefore shows up in the middle of something else: while processing one of the client's requests, the server sends an `InputRequiredResult` whose `inputRequests` contains `sampling/createMessage`. The client answers by retrying its request with the result in `inputResponses`.

*What is left to us.* MCP does not prescribe a user interaction model for sampling. A dialog, a side panel or any other interface pattern is acceptable.

*What is expected of us.* For trust, safety and security, there SHOULD always be a human in the loop who is able to deny a sampling request. Applications SHOULD make requests easy and intuitive to review, let users view and edit prompts before sending, and present generated responses for review before delivery.

*Resulting design.* The first checkpoint opens when the `InputRequiredResult` arrives. It shows the prompt in editable form and offers approve and deny actions. The second opens after the model responds and before the retry is sent. It displays the result the server would receive, whose fields are `role`, `content`, `model` and `stopReason`:

```json
{
  "role": "assistant",
  "content": { "type": "text", "text": "The capital of France is Paris." },
  "model": "claude-3-sonnet-20240307",
  "stopReason": "endTurn"
}
```